**Objects that hold role information in the Claude Compliance API**

Role information for compliance responses is described by two objects in the Claude Compliance API. They appear in the Roles reference, the same page that documents the List Compliance Roles, Get Compliance Role and List Compliance Role Permissions endpoints. The two objects have an identical one-line description and different names: one is called `RoleListResponse` and the other `RoleRetrieveResponse`.